**Q: What tools does Claude actually call when I schedule things inside a Claude Code session?**

Three cron tools back session-scoped scheduled tasks, which are prompts that Claude runs later within the session:

- `CronCreate` schedules a new task. It accepts a 5-field cron expression, the prompt to run, and whether the task recurs or fires once.
- `CronList` lists scheduled tasks along with their IDs, schedules, next run times and prompts.
- `CronDelete` cancels a task by ID.

You don't have to name them. A request such as `cancel the deploy check job` is enough, though you can reference the tools directly when you want to. The next run times displayed in the terminal rows under a `CronList` call require Claude Code v2.1.299 or later.